**Finding the authenticated user's account details in the TypeScript Agent SDK**

Details about the authenticated user are grouped into one object in the Claude Agent SDK for TypeScript. That object can hold `email`, `organization`, `subscriptionType`, `tokenSource`, `apiKeySource` and `apiProvider`, each a string that may be absent. To learn which API backend is in use, an application reads `apiProvider`, where `"firstParty"` and `"bedrock"` are example values. The type that describes the object is `AccountInfo`.

```typescript
function backendOf(account: AccountInfo): string | undefined {
  return account.apiProvider;
}
```